**Q: Isn't orchestrator-workers just parallelization with a fancier name? Either way you split a job across several LLM calls.**

No. The two differ in who chooses the subtasks and when. In simple parallelization, the subtasks are defined beforehand, so every input gets the same split. In the orchestrator-workers pattern, described in the Claude Cookbook recipe published on December 19, 2024, nothing about the split is pre-defined. A central LLM, the orchestrator, reads the specific input and decides at runtime what subtasks to create, then passes them to worker LLMs. That flexibility is the key difference, and it makes the pattern more adaptive than a pre-defined parallel workflow. If your subtasks really are predictable, simpler parallelization remains the better choice.